**Keeping "null" out of captured reply files**

A final turn in which Claude only used tools and produced no text gives a Claude Code Stop hook no `last_assistant_message` field. Extracting the missing field plainly would put the literal word "null" in the reply file. Adding jq's `// empty` filter writes zero bytes instead:

```sh
jq -r '.last_assistant_message // empty' >> "$E2E_REPLY_DIR/$sid.txt"
```

This line belongs to `e2e-stop-hook-capture.sh`, the capture script for self-hosted environment tests, in which `$sid` holds the session ID. It depends on `jq`, and every path through it ends with exit status 0 so that the turn is never failed. Self-hosted environments are a public beta on Team and Enterprise plans.